The user-research skill is part of the Design plugin in Anthropic's knowledge-work-plugins GitHub repository, defined in the file `design/skills/user-research/SKILL.md`. It helps plan, conduct and synthesize user research studies. Its description lists five trigger phrases: "user research plan", "interview guide", "usability test", "survey design" and "research questions". The skill also applies whenever the user needs help with any aspect of understanding their users through research.